A security analyst is writing a checklist for the day a developer's phone gets stolen. His draft has a single step, "log the person out everywhere", and he assumes that this stops everything running under their name.

The Claude API's Sign Out User endpoint (`POST /v1/organizations/users/{user_id}/sign_out`, in beta for Claude Enterprise organizations) covers that step, but it leaves three things untouched:

- API keys
- OAuth tokens that were not issued for the calling organization
- the member's Claude Code cloud sessions and routines

What it does end are the member's sign-in sessions and trusted devices wherever they use Claude, and the OAuth tokens issued to them for this organization. The analyst's checklist therefore needs separate entries for the three exceptions. Each request must send the header `anthropic-beta: admin-user-sign-out-2026-10-08`.